# Code review: a Python loop that compacts on demand

The change under review adds on-demand compaction (Claude API, beta `compact-2026-09-04`) to a chat loop on Claude Opus 5.6 in the Python SDK. On-demand compaction returns a signed `compaction` block that summarizes the messages sent. The submitted code runs after each reply is added to `history`:

```python
if response.usage.input_tokens > COMPACT_AT_TOKENS:
    summary = client.beta.messages.create(
        model="claude-opus-5-6",
        max_tokens=16000,
        system=SYSTEM,
        betas=["compact-2026-09-04"],
        messages=history,
        compaction={"type": "summarize"},
    )
    history.append({"role": "assistant", "content": summary.content})
```

**Token count.** The next request also sends the latest reply, so add `output_tokens` to `input_tokens`. Compact only when another turn is still coming, and set the limit near the real input budget.

**Stop reason.** Test `summary.stop_reason == "compaction"` before touching the content. With no summary, leave `history` alone and ask again after the next turn.

**Append versus replace.** The returned message replaces everything the request carried. Later requests need exactly one block, unaltered and with its `signature`, plus the beta header. Replacement also handles the second pass: sending `compaction` on a history that starts with a block yields a new block covering the old summary and all that followed, and only this newest block is sent afterward.

**Client.** Using `client.beta.messages` is correct. Code that calls `client.messages` and serializes blocks itself needs `to_dict()` or `model_dump(exclude_none=True)`, because plain `model_dump()` inserts `citations: null` and `text: null`, and the API rejects the block.

Revised version, where `turn` counts from 1 through the list `QUESTIONS`:

```python
conversation_tokens = response.usage.input_tokens + response.usage.output_tokens
if conversation_tokens > COMPACT_AT_TOKENS and turn < len(QUESTIONS):
    summary = client.beta.messages.create(
        model="claude-opus-5-6",
        max_tokens=16000,
        system=SYSTEM,
        betas=["compact-2026-09-04"],
        messages=history,
        compaction={"type": "summarize"},
    )
    if summary.stop_reason == "compaction":
        history = [{"role": "assistant", "content": summary.content}]
```